**Returning a Slack channel to Claude Tag's default participation**

Suppose a channel stores `mention_only`, and Claude should go back to reading the channel and replying when it can help. With the beta Claude Tag API, available only to Claude Enterprise organizations, the following update fails with `400`, since a reply mode that's already stored can't be removed:

```json
{"settings": {"reply_mode": null}}
```

The request that works writes the default explicitly, setting `reply_mode` to `{"type": "automatic"}`, which claude.ai labels **Respond automatically**.